Knowing when to stop reading a Claude Managed Agents (beta) event stream in C# takes more than spotting an idle status. A session that goes idle because it requires action is not finished, so the loop stays open. Any other idle, or a termination, closes it. Printing the idle event's `StopDetails` is useful, as a refusal can appear there. The check inspects the stop reason for `BetaManagedAgentsSessionRequiresAction`:

```csharp
if (e.Value is BetaManagedAgentsSessionStatusTerminatedEvent) break;
if (e.Value is BetaManagedAgentsSessionStatusIdleEvent idle
    && idle.StopReason.Value is not BetaManagedAgentsSessionRequiresAction) break;
```